The eval-audit-and-sweep skill from Anthropic's "Picking the Right Model" workshop verifies ground-truth labels, the expected answers that an eval scores against. Claude samples ten or so tasks and independently re-derives those answers. The skill's guide states that public benchmarks routinely ship with a non-trivial fraction of wrong or arguable labels, and that community re-annotations of widely used reasoning and coding benchmarks have repeatedly found meaningful label error rates in the originals.